**Q: I figure webhooks for the Sentry autofix quickstart should wait until `npm run fix` works from the command line. Is that the intended order, and how do I wire them up?**

Yes, the `anthropics/claude-quickstarts` project sets up webhooks only after the CLI path works. In Sentry, go to Settings > Developer Settings > New Internal Integration. Set the webhook URL to `<tunnel>/webhooks/sentry` and check `issue` under Webhooks. A disabled `issue` checkbox means the integration lacks read permission on issues and events, so grant that under Permissions first. Copy the integration's Client Secret into `.env` as `SENTRY_CLIENT_SECRET`, and then start the server with `npm run dev`.